`agents/webhook-demo.md` is the file that defines the demo agent in the `webhook-demo/` directory of the anthropics/claude-quickstarts repository, under `managed-agents/self-hosted-sandboxes/`. The file has two parts with separate jobs. Its frontmatter is the agent's configuration, and its prose is the agent's system prompt. This is the agent that the webhook-started providers (`cloudflare-containers/`, `cloudflare-worker/`, `daytona/`, `modal/` and `vercel/`) all run.